**Will summarized thinking flow word by word like a typewriter?**

*Q: Before I build the animation: our designer wants Claude's reasoning summary to trickle out at a steady pace. Is that what `thinking_delta` events look like on the Claude API?*

A: Plan for an uneven rhythm. With `display` set to `"summarized"`, streamed thinking text comes in bursts: it can arrive in large chunks, with pauses between them. A quiet stretch followed by a big piece of `delta.thinking` is expected behavior for this feature, even when your Python code prints each delta immediately with `flush=True`. Model choice matters as well. On Claude Opus 5.6 and Claude Sonnet 5.6, the summary arrives only after the reasoning ends, so it shows up after a pause.